**Q: What does Claude Academy's "AI in career planning" lesson actually cover?**

This lesson in the AI Fluency for Students course covers three areas, and each one splits the work between you and the AI differently.

- **Career mapping:** the AI supplies information, and you supply self-knowledge and values.
- **Skill building:** the AI serves as a coach while you develop specific capabilities.
- **Job searching:** the AI helps you research and practice, and you stay authentic.

In none of the three does the AI decide for you. Whether you work with Claude or another assistant, its part is to inform, coach and help you rehearse.